The fields on `workflow_run.error` are `workflow_run_id` and `error`. The `error` object holds a `type` and a `message`, the same fields as `result.error` on `workflow_run.status_ended`. Claude Managed Agents (beta) sends the event for an error in a dynamic workflow run and also for a run start that the server refused. When no run was created, `workflow_run_id` is `null`.